**The reference implementation of Claude's resize rule in Python**

Anthropic's reference implementation returns the size Claude resizes an image to: the largest aspect-preserving size within both the edge limit and the visual token limit. Its defaults are for the standard tier; high-resolution-tier models need `max_edge=2576` and `max_tokens=4784`. Use it instead of scaling to the edge length by hand, which would predict 1568×882 for a 1920×1080 screenshot and put every coordinate noticeably off target.

```python
import math


def count_image_tokens(width: int, height: int) -> int:
    return math.ceil(width / 28) * math.ceil(height / 28)


def resized_size(
    width: int,
    height: int,
    max_edge: int = 1568,
    max_tokens: int = 1568,
) -> tuple[int, int]:
    def fits(w: int, h: int) -> bool:
        return (
            math.ceil(w / 28) * 28 <= max_edge
            and math.ceil(h / 28) * 28 <= max_edge
            and count_image_tokens(w, h) <= max_tokens
        )

    if fits(width, height):
        return (width, height)
    if height > width:
        resized_h, resized_w = resized_size(height, width, max_edge, max_tokens)
        return (resized_w, resized_h)

    aspect_ratio = width / height
    lo, hi = 1, width
    while lo + 1 < hi:
        mid = (lo + hi) // 2
        if fits(mid, max(round(mid / aspect_ratio), 1)):
            lo = mid
        else:
            hi = mid
    return (lo, max(round(lo / aspect_ratio), 1))


print(resized_size(1920, 1080))  # (1456, 819)
```